The Local Server Security guide for the Model Context Protocol (MCP), docs version 2026-07-28, deals with MCP servers that run on a machine controlled by you or by your organization's users. That means a laptop or workstation, with the server typically launched over the stdio transport. Several topics are outside its scope: deploying and hardening remote or hosted servers, attackers with physical access, targeted nation-state attacks, and protocol-level attacks. The protocol threat model, which includes OAuth flows, token handling, state handle hijacking and confused deputy attacks, is covered by MCP's Authorization and Security Best Practices pages.